To influence how much reasoning Claude Sonnet 4.6 does without fixing a manual budget, a developer adjusts the effort parameter and leaves the amount of thinking to the model. On the Claude API that parameter is `high` by default for this model. The older alternative, extended thinking configured with `budget_tokens`, is deprecated on Claude Sonnet 4.6. The effort-steered mode in which the model decides is called adaptive thinking.